**When Claude browses with the browser use tool, do websites see traffic from Anthropic's servers? And should I tell my users anything?**

Sites see you, not Anthropic. The browser for the `browser_toolset_20260801` toolset runs in your environment, so the sites Claude visits see the network identity of your executor, the code that carries out the tool calls. Your application runs every call against its own browser automation, and none of those actions run on Anthropic's side. Page content reaches the Claude API only as the tool results your application returns.

As for your users, inform them of the relevant risks and obtain their consent before you enable browser use in your product. One such risk is that webpages can contain text written to manipulate Claude.